The Meta-Framework (Skill 9) of the scientific-problem-selection skill, which ships in Anthropic's bio-research plugin, lists four aims for the first year. The researcher executes the planned project and turns to the skill's frameworks when stuck. Living documents, the planning files such as the decision tree and risk matrix that are meant for ongoing use, are kept updated. The fourth aim concerns the method rather than the project: evaluate the process and refine it.